**Q: What security and compliance does Claude for Nonprofits offer?**

According to Anthropic, Claude for Nonprofits plans include enterprise-grade security and advanced permissions that help an organization control who can access data. The plans are configurable to meet compliance needs under four standards: SOC 2 Type II, ISO 27001, ISO 42001 and CSA Star. Anthropic's word is "configurable," so the claim concerns how a plan can be set up to meet those needs. Anthropic also states that a nonprofit's data isn't used to train its models by default. More details are published at trust.anthropic.com.